To find out whose Datadog application key is in use, send `GET /api/v2/current_user`. Looking up a specific person takes `GET /api/v2/users/{id}`. Browsing users is done with `GET /api/v2/users`, which has paging parameters `page[size]` and `page[number]` along with `sort`, `filter` and `filter[status]`. This set of calls is described in the Datadog API reference bundled with the `datadog-api` skill of the datadog plugin in Anthropic's claude-tag-plugins repository, where `${DD_API}` is the API base URL.

```
curl -H "DD-API-KEY: ${DD_API_KEY}" \
     -H "DD-APPLICATION-KEY: ${DD_APP_KEY}" \
     "${DD_API}/api/v2/current_user"
```